Upload is the control that makes an organization's own desktop extension, a local MCP server packaged as an `.mcpb` file, installable from the directory in Claude Desktop. It exists on Claude Team and Enterprise plans, and an Owner can perform it. Enterprise plans add a second path: a member whose custom role sets **Libraries** to **Can manage** can also upload a desktop extension for the organization.